**I only need a plain, unlabeled link between two HubSpot records. I think there's a v4 call that needs no request body at all. Is that right?**

Yes. In the HubSpot CRM v4 associations API, as documented for the HubSpot plugin in anthropics/claude-tag-plugins, a path containing `default` associates two records with the default (unlabeled) type and takes no body:

```
PUT /crm/v4/objects/{from}/{fromId}/associations/default/{to}/{toId}
```

To undo links, use the delete call:

```
DELETE /crm/v4/objects/{from}/{fromId}/associations/{to}/{toId}
```

Note the scope of that `DELETE`: it removes all associations between the two records, not just the default one.